**Channel memory in Claude Tag**

Channel memory is where Claude Tag saves something it has been asked to remember for a channel. It suits corrections to how a metric is counted that should hold from now on. For instance, if a team decides that reactivated accounts should not count as signups, someone asks Claude Tag to remember that rule for the channel, and the correction is saved for that channel.